No action was required in response to Claude.ai's reduction in initialization handshakes with Model Context Protocol (MCP) servers, because the change is a performance improvement. Anthropic said so in a draft that classified the change under the type Improvement and was still awaiting comms review. That draft belongs to the anthropics/claude-ai-mcp repository on GitHub, and its title is "Reduced MCP session initialization overhead".